`integrate_cross_system` is the complete pipeline function in the scvi-tools skill's sysVI reference (bio-research plugin, `anthropics/knowledge-work-plugins`). It integrates datasets from different technological systems. Its input `adatas` is a dictionary of `{system_name: AnnData}`, and it returns the integrated AnnData and the trained model. The remaining parameters have defaults, including 4000 highly variable genes and 30 latent dimensions.

```python
def integrate_cross_system(
    adatas: dict,
    system_key: str = "system",
    batch_key: str = "batch",
    cell_type_key: str = "cell_type",
    n_top_genes: int = 4000,
    n_latent: int = 30
):
```